A regional library network imports Claude organization events every 30 minutes into a table that has no unique column. The developer has learned that a slow-to-appear event can miss its time slot and wants a safety net that does not double the rows.

With window polling on the Compliance API Activity Feed, an activity indexed after its window closed never shows up in a later, cleanly tiled window. Two remedies exist:

- **Overlap:** widen each new window so that it covers the last few minutes of the previous one. After a window with `created_at.lt=2026-04-20T07:30:00Z`, the next could use `created_at.gte=2026-04-20T07:25:00Z`.
- **Reconciliation:** keep the windows as they are and run a periodic pass that re-queries an older window.

Either remedy returns some activities twice, so both depend on deduplicating on the activity `id`. A unique constraint on that column gives the library's table the required key.